**Get Plugin Usage and Get Artifact Activity (Claude Platform Organization API)**

Get Plugin Usage and Get Artifact Activity are per-day analytics endpoints in the Claude Platform Organization API:

```
GET /v1/organizations/analytics/plugins
GET /v1/organizations/analytics/artifacts
```

Get Plugin Usage returns, for each plugin, install and invocation usage on a given day, with pagination. Get Artifact Activity returns artifact-creation activity for a given day, and it breaks that activity out by MIME type.